**How to Start Using /risk-score on a New Repo**

These steps cover first use of PagerDuty Pre-Commit Risk Score, PagerDuty's plugin in the claude.com plugin marketplace. The plugin compares uncommitted code changes with PagerDuty incident history and produces a score, with the aim of exposing deployment risk ahead of shipping.

**Step 1: Have a PagerDuty API key ready.** The plugin requires one.

**Step 2: Run the command in the new repo.**

```
/risk-score
```

**Step 3: Let the plugin connect the repo to a PagerDuty service.** There are two routes. The plugin can auto-detect the service by matching the repo name, or it can let you pick the service from a list.

**Step 4: Rely on the saved mapping afterward.** The link between repo and service is cached. The plugin's listing says that this makes subsequent checks instant.

**Step 5: Run the command again before committing to a production service.** At that point the plugin checks whether the service has any active P1/P2 incidents, where P1 and P2 are incident priority levels. If such an incident is under way and your changes touch code related to it, the plugin warns you.

**Step 6: Read any warning before you commit.** The warning exists to help you avoid making things worse during an outage. It depends on two conditions holding together: an active P1/P2 incident on your service, and changes that reach code connected to that ongoing incident.